**Bucket requirements for the file store on Kubernetes**

The file store bucket keeps file contents for the Files API (preview) when self-hosted Claude Managed Agents runs on Kubernetes. Create it as a private bucket that contains nothing else. Leave it free of rules that delete, archive, or lock objects. AWS adds one more condition: the bucket goes in the same account as your server's identity.